An error code the on-call developer has never seen appears while she works on Enterprise Frontier Safeguards (EFS) for an insurance quote chatbot that her company builds on Claude and sells to brokers. She pastes it into the team's chat history, finds nothing, and starts a spreadsheet to record codes and guesses about their meaning.

The place to look it up is the EFS "Troubleshooting" guide for platforms, meaning companies that serve Claude to their own customers. Error codes are one of its three subjects. The other two are changes that get refused and controls that are missing, so the same guide applies if an edit is rejected or an expected setting can't be found.

One rule is worth checking early when the company has linked organizations: changes in the Verification Portal can then be made only by someone with admin rights in all of them. EFS is in beta.